Users of a home-repair assistant ask a question, go off to try the fix, and return twenty minutes later. The developer turned on automatic prompt caching in Claude's Messages API with a top-level `cache_control` field, but the stored history is no longer being reused after those pauses.

The default explains it. Automatic caching gives entries a 5-minute TTL (time to live), and a twenty-minute gap outlasts that. A 1-hour TTL is requested by adding `ttl` to the same top-level field:

```json
{ "cache_control": { "type": "ephemeral", "ttl": "1h" } }
```

The longer lifetime has a higher write price: 2 times the base input token price, compared with 1.25 times for the 5-minute default. On Claude Opus 5.6 that is $8 per million tokens written, against a $4 base. The top-level field isn't accepted on Amazon Bedrock (`bedrock-runtime`), which needs explicit breakpoints on blocks.